**Order of calls for an eDiscovery script on the Compliance API**

*Should I download chats first and sort out whose they are afterwards?*

The typical flow runs the other way, starting from people:

1. List the users of one or more organizations with `GET /v1/compliance/organizations/{org_uuid}/users`, which needs the `read:compliance_user_data` scope on your Compliance Access Key.
2. Filter that list against your own external records.
3. Feed the remaining `user_...` IDs into chat and project queries. For chats and messages, the filter is `user_ids[]`.

Step 1 has a limit to plan around: it returns only active members, since removed users leave the list immediately. Their historical activity stays queryable in the Activity Feed, by the same ID, for the full retention window.